**Hybrid tool discovery in MCP**

A hybrid strategy combines several search approaches behind the `search_tools` meta-tool that a Model Context Protocol (MCP) host offers in progressive discovery, the pattern of loading tool definitions only as needed. One form scores tools across both keyword rankings and embedding rankings. Another form chooses a different strategy depending on the use case or the query. The other strategies available for MCP tool discovery are keyword-based, embedding-based and subagent-based search.